Slugs are the identifiers of matters in the matter-workspace skill of Anthropic's ai-governance-legal plugin (claude-for-legal repository). They are lowercase with hyphens, as in `acme-msa-2026`, `zenith-renewal` and `vendor-xyz-nda`. As its first step, the `new <slug>` subcommand confirms that the slug is not already present in `matters/<slug>/` or `matters/_archived/<slug>/`. If it has been used, the user is asked to pick a different slug.